Rafael learns best by reading working code. He has been piecing together an interactive interface for his Model Context Protocol (MCP) server from scattered snippets, and he wants one place with the real implementation and samples he can run.

For MCP Apps, the MCP extension for interactive UI applications, that place is the GitHub repository `modelcontextprotocol/ext-apps` at https://github.com/modelcontextprotocol/ext-apps. It holds the source code, the examples and the issue tracker. Rafael can clone it and start the `basic-host` test host that lives among the examples (commands for macOS or Linux):

```bash
git clone https://github.com/modelcontextprotocol/ext-apps.git
cd ext-apps/examples/basic-host
npm install
SERVERS='["http://localhost:3001/mcp"]' npm start
```

The test interface then opens at `http://localhost:8080`, where he selects a tool, calls it and sees his UI rendered in a sandboxed iframe.